Aisha wrote her own retry code for Claude Fable 5 requests that a safety classifier blocks. It reads a value from the blocked response to lower the price of the retry on Claude Opus 4.8, and it crashes on short test prompts because that value is empty.

The value is `fallback_credit_token`, found in `stop_details`. It is present only when the blocked request had a billable cached prefix, and it is `null` otherwise, so an empty value is normal and must be handled. In the Python SDK:

```python
details = blocked_response.stop_details
credit = getattr(details, "fallback_credit_token", None) if details else None
```

When `credit` is `None`, Aisha sends the Opus 4.8 retry without a token. When it holds a value, redeeming it bills the cached prefix at the cache-read rate. Redemption is for client-side fallback only; requests using the server-side `fallbacks` parameter get that rate automatically.